`chat_cowork_unified` is a `product` value in the legacy Claude Enterprise report `GET /v1/organizations/analytics/user_usage_report`, which requires the `read:analytics` scope. It stands for Chat and Cowork unified, meaning Cowork's features inside claude.ai chat. When a member has it turned on, that member's chat and Cowork usage is reported under `chat_cowork_unified` instead of `chat` or `cowork`. The value is accepted as a filter only where Chat and Cowork unified is available.